`stop_reason: "max_tokens"` is the stop reason that the Claude API reports for a prompt cache pre-warm, meaning a request sent with `max_tokens: 0` to write the cache before real traffic arrives. The same response carries an empty `content` array and a filled-in `usage` block:

```json
"content": [],
"stop_reason": "max_tokens"
```

No text block exists to read, so `usage` is the informative part. It shows the cache write in `cache_creation_input_tokens`, and zero output tokens are billed.